Question, call, result: a cURL request that hands a tool's output back to `claude-opus-5-6` on the Claude Messages API lists the conversation in that order. The tool definition is sent again in `tools`, and the middle entry of `messages` is the replayed `assistant` turn.

```json
{
  "model": "claude-opus-5-6",
  "max_tokens": 16000,
  "tools": [{
    "name": "get_weather",
    "description": "Get current weather for a location",
    "input_schema": {
      "type": "object",
      "properties": {"location": {"type": "string", "description": "City name"}},
      "required": ["location"]
    }
  }],
  "messages": [
    {"role": "user", "content": "What is the weather in Paris?"},
    {"role": "assistant", "content": [
      {"type": "text", "text": "Let me check the weather."},
      {"type": "tool_use", "id": "toolu_abc123", "name": "get_weather", "input": {"location": "Paris"}}
    ]},
    {"role": "user", "content": [
      {"type": "tool_result", "tool_use_id": "toolu_abc123", "content": "72°F and sunny"}
    ]}
  ]
}
```